A competitive intelligence analyst maintains the cards his company keeps in Klue. Some are out of date, a few should be removed, and a new one is needed. Before connecting anything, he wants to know whether Claude could only read those cards or also change them.

The Klue connector in the Claude marketplace includes tools for both. For finding and reading, it has `klue-cards_search`, `klue-cards_fetch` and `klue-cards_extract_cards`. For changing cards, it has `klue-cards_create_card`, `klue-cards_update_card` and `klue-cards_delete_cards`.

By their names, these match his list: search and fetch to locate the stale cards, update to revise them, delete to remove the obsolete ones, and create for the new one. The Klue listing also states that content in Klue can be updated directly via Claude.